# Diagnosing Three Common Failures in the Zoom Video SDK for Windows

The partner-built Zoom plugin for Claude, in the GitHub repository anthropics/knowledge-work-plugins, includes a skill named `video-sdk/windows`. It guides development with the Zoom Video SDK for Windows, a C++ library for custom video applications. Under the heading "Most Critical Issues (From Real Debugging)", the skill lists three problems. Match your symptom to one of the cases below.

**Is the build failing with abstract class errors?** The skill traces these errors to missing virtual method implementations. Compare your class against the Delegate Methods reference, `references/delegate-methods.md`, which documents all 80+ callback methods, and add the implementations you left out.

**Does the application build, but its callbacks never fire?** Callbacks are the methods the SDK calls to report events to your code. The skill puts this failure first on its list and blames a missing Windows message loop, the loop in which an application processes Windows messages. By the skill's own figure, that missing loop accounts for 99% of issues. The guide to read is `troubleshooting/windows-message-loop.md`, which the skill marks as critical.

**Does a video subscribe call return error 2?** According to the skill, the application is subscribing too early. Move the subscription into the `onUserVideoStatusChanged` callback. The skill covers this in `examples/video-rendering.md`. With the Canvas API, where the SDK does the rendering, a subscription attaches a user's video to a window, as in this line from the skill's multi-user layout example (arguments after the window are elided there):

```cpp
user1->GetVideoCanvas()->subscribeWithView(user1Window, ...);
```

For a symptom that fits none of the three cases, the skill offers `troubleshooting/common-issues.md`, with a quick diagnostic checklist and error code tables.